**Quickest way to debug Claude Code metrics on the console without waiting a minute between exports?**

Use the `console` exporter and shorten the export interval. `OTEL_METRIC_EXPORT_INTERVAL` is measured in milliseconds, so `1000` makes Claude Code export its OpenTelemetry metrics every second in place of the 60000 ms default. Set these three variables before you run `claude`:

```bash
export CLAUDE_CODE_ENABLE_TELEMETRY=1
export OTEL_METRICS_EXPORTER=console
export OTEL_METRIC_EXPORT_INTERVAL=1000
```

The first variable turns telemetry on, and the second chooses the console as the metrics destination. Reduced intervals are meant for debugging, so reset the interval for production use.